Three people at a mid-sized bank share a lunch table and a complaint. The analyst spends late nights assembling pitchbooks, the slide decks that bankers present to clients. The onboarding officer has a queue of KYC (know your customer) files to screen. The controller dreads closing the books when each month ends. All three jobs are covered by the ten financial services agent templates that Anthropic announced on May 5, 2026, and the names map directly onto the work. Pitch builder is the agent for building pitchbooks, KYC screener is for screening KYC files, and Month-end closer is for closing the books at month-end. Those are three of the ten. Anthropic describes such tasks as some of the most time-consuming work in financial services, and each template gives a firm a working agent to start from.